Employment counsel at a company with one open complaint is planning her week. She has a follow-up interview to prepare, two accounts to compare, and a decision to make about what else to collect. She wonders what sort of questions she can put to Claude about the record.

The `investigation-query` skill, from the Employment Counsel Plugin (employment-legal) in Anthropic's claude-for-legal repository, answers questions against an investigation log, and its examples show three kinds. One asks what a respondent said about a particular event:

```
/employment-legal:investigation-query [matter name]
What did the respondent say about the December team dinner?
```

Another compares accounts:

```
/employment-legal:investigation-query [matter name]
Where do the complainant's and respondent's accounts conflict?
```

The third looks for gaps:

```
/employment-legal:investigation-query [matter name]
What do we still need?
```

She uses the first before the interview, the second for the comparison, and the third to plan next steps.